**Q: My Zoom auth listener class fails with `C2259: 'AuthServiceEventListener': cannot instantiate abstract class`. I skipped the methods wrapped in `#if defined(WIN32)` since they looked optional. They are optional, right?**

No, you need to implement them. The Zoom plugin's troubleshooting checklist for the Zoom Meeting SDK for Windows, in Anthropic's knowledge-work-plugins repository, says to implement every pure virtual method of the event interfaces, including the WIN32-conditional ones inside `#if defined(WIN32)` blocks. It gives the counts as 6 methods for `IAuthServiceEvent` and 9 methods for `IMeetingServiceEvent`. Read the note that accompanies the compiler error as well, because it can name the member still left abstract, as in `'void IAuthServiceEvent::onNotificationServiceStatus(...)': is abstract`.